Two Opus, two Sonnet and one Haiku is the whole lineup on the platform with the narrowest coverage of classifier refusals, which are Messages API responses whose `stop_reason` is `refusal` because a safety check declined the request. The Opus pair is Claude Opus 5.5 and Claude Opus 5, the Sonnet pair is Claude Sonnet 5.6 and Claude Sonnet 5.5, and the remaining model is Claude Haiku 5.5. That lineup, with the status Available, belongs to Microsoft Foundry (hosted on Azure).